After the cloud admin created a bucket for a lighting manufacturer's internal spec-sheet drafter, a key showed up alongside it. The developer wonders whether that one can also serve as the company-controlled key for the workspace.

It shouldn't. For Enterprise Frontier Safeguards (EFS, in beta) on Claude Models on Google Cloud (Anthropic managed), the bucket's own key is created together with the bucket, and the workspace's customer-managed key needs to be a different one.

Create that second key in Google Cloud KMS. Then register it with Anthropic under **Encryption keys**, found on the Claude Console's Data retention page with **Organization** selected. In the customer-managed key instructions, follow the **Claude Platform** tab and stop before **Attach the key to a workspace**. The key gets selected later, while EFS is being turned on for the workspace.